**Q: Some of our employees already have personal Claude accounts on their work email. Can I pull those into our Claude Enterprise org as a trial and switch it off if people complain?**

You can bring them in, but not as a trial. The setting is called domain claiming, and it brings the personal accounts on your company's email domain into your Claude Enterprise organization. Once domain claiming is on, it can't be reversed. That makes it one of four settings that are hard to undo in a rollout, along with organization topology (how many organizations you run), group structure, and data retention. Make the decision deliberately before you turn it on, since there is no switching back.